**Q: I have more changes for a merge request that's already open, but Claude Code's `/ship` won't push and says GitLab `may land merge request`. What's it worried about?**

The messages `may land merge request` and `may land pull request` mean that your request is already open and the host may merge it by itself, as happens with auto-merge on. It could then merge without your newer work.

To prevent that, first stop the automatic merge:

* **GitLab**: turn off auto-merge.
* **Azure DevOps**: cancel auto-complete.
* **bitbucket.org**: remove the pull request from the merge queue.

Then commit the newer work and push it from your shell:

```
git push <remote> <branch>
```